**Incident review: a cleanup job that cut workflow runs short**

*Context.* A scheduled job tidied Claude Managed Agents sessions (beta) by archiving or deleting any that reported `idle`. Some of those sessions used dynamic workflows, where the agent starts a run that works through phases with its own threads.

*What happened.* Several sessions were `idle` only because their runs were paused. Some cleanup requests failed with a 400 whose `error.details.error_code` was `"workflow_run_open"`. Others succeeded and ended runs whose output was still wanted. Both outcomes are possible while a run is open, whatever status the session reports, so the job had no guarantee of being refused.

*Why the dashboard missed it.* An accepted archive ends each open run with `result.type: "stopped"`. That run's `workflow_run.status_ended`, along with the `phase_ended` of any phase still open, does not arrive on the stream. We recovered them by listing each archived session's events. For the deleted sessions, no `workflow_run` event reported the end of the runs at all.

*Changes made.*

- The job skips any session with an open run whose work is still wanted.
- For the rest, it either asks the agent in a `user.message` to stop its runs or waits for each run's `workflow_run.status_ended`. It prefers asking when a run is paused, since a paused run might not end by itself.
- It sends the archive or delete only once the runs have ended and the session is `idle`.
- It expects a delay between those two moments. After a run ends, the session usually stays `running` while the agent takes its turn on the ending notice. An idle with `requires_action` or `retries_exhausted` can come first, and an interrupt or the budget can hold the notice.